**Browsing first, signing in later**

A concert-ticket company notices that fans give up when its Claude connector asks for a login before showing anything. The developer, Hiro, considers running two separate servers, a public one for event listings and a private one for orders.

Lazy authentication makes the split unnecessary. With it, a remote MCP server (the server behind a Claude connector) offers some tools without the user's account, so people can use those right away. Sign-in is required only when Claude reaches a tool that needs the user's account.

Hiro leaves the event-search tool open and requires sign-in for the tool that lists a fan's orders. A fully authless server, the `none` authentication type, wouldn't suit him, because it accepts requests from anyone who has its URL. Lazy authentication keeps some tools open and protects the others.